**Zoom Tasks API: how do I see who a task is assigned to, and change that?**

Three operations under the Assignee tag handle this, according to the Tasks reference in the Zoom plugin of Anthropic's knowledge-work-plugins repository:

```
GET    /tasks/items/{taskId}/assignees            GetAssigneesOfATask
POST   /tasks/items/{taskId}/assignees            addTasksAssignees
DELETE /tasks/items/{taskId}/assignees/{userId}   removeTaskAssignee
```

The GET call returns a task's assignees and the POST call adds assignees to it. Removing someone takes a DELETE whose path carries both the task's ID and that person's `{userId}`. The right-hand names are operation IDs, and their capitalization differs: `GetAssigneesOfATask` begins with a capital letter, while the other two begin in lowercase.